Connected headphones do not change where the sound goes when Claude translates a face-to-face conversation. The spoken translations still come from the phone's speaker, and the phone's microphone still picks up what both people say. This audio behavior is part of live translation, in which two people share one phone. Pro, Max, and Ultra subscribers have it as a beta in Claude for Android and, on iPhone only, in Claude for iOS.